**Q: I'm picky about what goes into my HubSpot. If I approve the prospect list in grow-pipeline, I still get asked separately before it's written there, right?**

Yes. In the list-building step of `grow-pipeline`, a skill in Anthropic's Small Business plugin, writing the list into HubSpot needs its own yes, and the request states the count of contacts and companies. Declining is fine, because the XLSX spreadsheet file is the deliverable.

Two other checkpoints sit in the same step. Before the list is built, you get one correction pass on the ideal customer profile; the skill's own example is "yes, but not the ones under 10 employees", which it rates as worth more than any enrichment. You then approve the finished list before any outreach copy is written.